**`closed` and `note_result()`**

`closed` is the set of tool call IDs that already have a result, and `note_result()` fills it in a Python client for Claude Managed Agents async tools. The ID field depends on the event type, as the code shows. The event loop skips any call found in `closed`. Custom tool code should also look up its call's ID there before a step that can't be undone.

```python
def note_result(event) -> None:
    if event.type == "user.custom_tool_result":
        closed.add(event.custom_tool_use_id)
    elif event.type in ("agent.tool_result", "user.tool_result"):
        closed.add(event.tool_use_id)
    elif event.type == "agent.mcp_tool_result":
        closed.add(event.mcp_tool_use_id)
```